Before an upgrade meeting, a developer at a parking-garage payments company scrolls through old terminal history. She is trying to work out which version of the Claude connection software went onto the Kubernetes cluster last quarter, and the history has gaps.

One command answers it for the Claude Enterprise MCP tunnel stack, provided the install was made with `helm`:

```bash
helm list -n mcp-tunnel
```

The output shows the chart version. Each tunnel stack release is listed under its chart version, so that number is the release to look up: chart `3.0.0` means release 3.0.0. Anthropic supports chart 3.0.0 and later.

A Docker Compose deployment is identified another way, by the image digests in the `.env` file of its deployment directory.